# Memo: capacity and cost assumptions for Claude Opus 5.6

**To:** platform and finance leads
**About:** moving our invoice-reading service from Claude Opus 4.6 to Claude Opus 5.6 on the Claude API

**Capacity commitment.** Claude Opus 5.6 doesn't support Priority Tier. Our organization has a Priority Tier commitment, so capacity for this model needs its own plan. The same applies to workloads arriving from Claude Opus 4.8, 4.7, 4.5 or 4.1.

**Rate limits.** On the Claude API, Claude Opus 5.6 and Claude Opus 5.5 share rate limits, custom limits included. The ramp limit is separate for Claude Opus 5.6, so we should shift heavy traffic in stages.

**Text volume.** Against Claude Opus 4.6, 4.5 and 4.1, the newer tokenizer can need up to about 35 percent more tokens for the same text. A batch of invoices that measured 20,000 tokens could reach roughly 27,000. Cost estimates, `max_tokens` values and compaction triggers all need headroom, and our client-side estimator should be compared with token counting.

**Scanned pages.** High-resolution image support turns on automatically. The long-edge limit moves from 1,568 to 2,576 pixels, and the visual token limit from 1,568 to 4,784. One full-resolution scan can use about three times the tokens it did before. Where the extra detail isn't needed, we downsample before sending.

**Prompt caching.** The minimum cacheable prompt, the shortest prompt eligible for caching, is 512 tokens on Claude Opus 5.6. That is below the minimum on Claude Opus 4.8 through 4.1 and below Claude Sonnet 5's 1,024 tokens. Shorter prompts become cacheable without a code change.